**With the Zoom Video SDK for Windows, I figured `setExternalVideoSource()` starts streaming my custom frames by itself. Is that right? Nobody in the session sees my video.**

No, setting the source is not enough. You must also call `startVideo()` on the video helper afterward. That call triggers `onStartSend`, the callback in your `IZoomVideoSDKVideoSource` implementation where sending begins. The Send Raw Video example in the partner-built Zoom plugin (anthropics/knowledge-work-plugins) lists "Video Not Showing" as a common issue and names the missing `startVideo()` call as its cause. Its fix is this pair of calls, in this order:

```cpp
videoHelper->setExternalVideoSource(source);
videoHelper->startVideo();  // Required!
```

In the example's `VideoSource` class, `onStartSend` launches the thread that sends frames.